A support agent's record shows no monthly cap, yet he reports being stopped from spending more this week. Mehmet Chowdhury, the admin handling his request, is looking at the `spend_summary` field of a spend limit increase request in the Claude API. That field is a per-member effective-limit report row, the same kind returned by `GET /spend_limits/effective`, and it describes a single `period`.

When its `amount` is `null`, no limit applies for that row's `period` only. Each period resolves independently, so a `"weekly"` or `"daily"` limit may still cap the member while the `"monthly"` row shows none. Mehmet needs to look at the other periods before concluding that the agent is unrestricted.